In-app spend notifications reach Claude Enterprise users at two thresholds, 75% and 95%. According to Anthropic's July 2, 2026 announcement, users can also request a limit increase directly from their admin without leaving Claude. These user thresholds differ from the alerts sent to admins, which arrive at 75% and 90% of an org-level spend limit.